**An unlink holds until the next code exchange**

An unlink, in Linked billing under Claude Platform OAuth (a beta service), ends the connection that ties a customer's Claude organization to their user profile in your organization. Its effect on traffic is direct: new requests that bill the customer stop. They stay stopped until the customer gives a new approval and you exchange the code that comes from that approval. The approval alone does not end the stop, because the code exchange is the step that does.